A sales director who lives in slide decks and workbooks doubts that any AI can handle her messy files. She has seen polished demos before and was not persuaded.

Some Thomson Reuters employees started out skeptical too. In a Q&A with Anthropic, CTO Joel Hron said one surprise of the company's pilot of Cowork, Anthropic's product that lets Claude work autonomously with local files, was how strong it is with everyday enterprise files, especially spreadsheets and presentations. He called its ability to analyze, transform and generate outputs in those formats extremely impressive, even early on. Some people who were skeptical at first, he said, came back a couple of hours later saying, "I'm converted." Hron's point was that in an enterprise this credibility is earned through real workflows, not demos.